Claude for Financial Advisors, Anthropic's plugin of advisor workflows for Claude Cowork, requires the advisor's explicit approval for any action that writes back to an external system. CRM (customer relationship management) updates and client drafts are the examples its README gives. The rule applies across all of the plugin's skills: every write to a client system pauses until the advisor approves it.